**Q: We're picking between Rust and Go for a new Claude service, and automatic retry on refusals matters to us. Does that affect the choice?**

A: It does. Automatic retry on another model comes from the client-side refusal fallback middleware (beta), which ships in seven Claude SDKs: Python, TypeScript, C#, Go, Java, PHP and Ruby. Go is on that list, where you'd use `betafallback.BetaRefusalFallbackMiddleware()`. The Rust SDK doesn't include the middleware, and the `ant` CLI doesn't have it either. If you want the SDK itself to catch a `stop_reason: "refusal"` response and work through a list of fallback models, choose Go or one of the other six languages.